**`daemon` set for approvals, unset for tools (Python)**

`daemon=True` is passed only to approval threads in the Python reference client for Claude Managed Agents async tools, so an approval that nobody has answered doesn't delay program exit. Threads that execute custom tools are started without the flag, and a running tool completes before the program ends. The approval threads also share `approval_lock`, a `threading.Lock` that lets a person see one approval at a time.

```python
approval_lock = threading.Lock()
threading.Thread(target=confirm, args=(event,), daemon=True).start()  # approval
threading.Thread(target=run, args=(event,)).start()  # custom tool
```